News that a dynamic workflow run is over reaches the agent through a channel your client can't see. In Claude Managed Agents (beta), the visible part is `workflow_run.status_ended`, followed by the agent taking a turn. Between those two, the server hands the agent a message that is absent from every event stream. Expecting it to surface as `agent.thread_message_received` from the run is an error, so don't wait for that event. The hidden message is called the ending notice.